**Controlling exactly what the model sees about a tool**

In the OpenAI Agents SDK, a Python signature such as `def check_policy(category: str, amount: float) -> dict:` and the docstring beneath it are the raw material from which `@function_tool` builds a schema. A developer porting that tool to the Claude Agent SDK states the same information directly, and the model sees it as written. The name, description and schema become the arguments of the `@tool` decorator:

```python
@tool("check_policy", "Look up the expense policy for a category...", {"category": str, "amount": float})
```